GC AI, a platform that in-house legal teams use to research questions, review contracts and draft documents, has an architecture that now supports coordinated multi-agent workflows, according to the Claude customer case study on the company. In such a workflow, one legal task is divided among specialized agents, each responsible for a different part of it. The case study names three parts: retrieving relevant statutes, analyzing documents, and synthesizing the findings into structured legal analysis.